OKX-Global-ATK-Simple is a plugin listed in the Claude marketplace, and its listing offers an "Add to Claude" option for connecting it. The listing sums up its scope in one line: "Crypto markets, smart money, news and portfolio data". Those four areas, all reached through a connector to the OKX crypto exchange, describe what Claude can look up once the plugin has been added.